An aquarium shop wants an agent that researches which fish can share a tank, reading only a few hobbyist references that the staff trust. The freelancer hired for the job has settled on Claude Managed Agents and must now pick a platform.

Web domain restrictions in Managed Agents are in Beta, for all models, on three platforms: the Claude API, Claude Platform on AWS, and Claude Models on Google Cloud (Anthropic managed). Managed Agents is not listed for this feature on Microsoft Foundry or on Claude Models on Google Cloud (Google managed), where only the Messages API appears.

On any of the three, the freelancer sends the required `managed-agents-2026-04-01` beta header and sets `allowed_domains` on the `web_search` and `web_fetch` entries of the agent toolset. Each list holds up to 64 ASCII domains, and `web_fetch` domains carry no path.